The `anthropic-ratelimit-tokens-*` headers on Claude API responses follow whichever limit in effect is the most restrictive. An exceeded per-minute token limit on a workspace, for instance, puts that workspace's values in them. Where no workspace limits apply, they return total tokens remaining, with input and output tokens added together. The group has three members: `anthropic-ratelimit-tokens-limit`, `anthropic-ratelimit-tokens-remaining`, which is rounded to the nearest thousand, and `anthropic-ratelimit-tokens-reset`, an RFC 3339 time.